**Q: I'm curious how Claude Code in the terminal picks up what I change in the Enterprise Admin Console. Also, does Anthropic keep any log of that?**

Claude Code downloads the settings. Each time it does, it sends the token that it received at the developer's sign-in to `api.anthropic.com`, and it gets back the settings for that particular developer.

Anthropic records these downloads while usage analytics is on. A record includes three items:

- the developer's Claude account ID
- the time
- the Claude Code version

The token used for the download can read the developer's profile and the Claude Desktop configuration that applies to them, including your **Connection** settings, but it can't run a model.